A platform engineer at a logistics firm is writing the error handler for an in-house LLM gateway. He wants Claude Code to recover by itself when the upstream refuses one of the values in the `anthropic-beta` header, and he asks what his `400` has to say.

Claude Code resends the request once without a rejected `anthropic-beta` value that its retry covers, provided the error message names that value. Two forms work:

* The API's own `Unexpected value(s)` sentence, listing the value for the `anthropic-beta` header.
* The token `capability_rejected: beta_header:` followed by the value.

If the message of the `400` that his gateway returns already carries the value in either form, the gateway needs no change. Most values covered by this retry require Claude Code v2.1.314 or later.